**`claude rm` refused to delete my Claude Code background session because of its worktree. How do I override that?**

The retry depends on the reason. If the refusal was over unpushed commits, this form (v2.1.260 or later) tries the deletion again and discards the worktree:

```bash
claude rm <id> --discard-unpushed <commit>@<worktree-id>
```

If Claude Code refused because it couldn't remove the worktree, this form (v2.1.268 or later) tries again and removes the worktree directory anyway:

```bash
claude rm <id> --force-remove-worktree <worktree-id>
```

In both cases, copy the command from the `claude rm` message that offers it. Background sessions belong to agent view, which is in research preview.